**Code review: running and closing a TypeScript browser driver**

*Context:* the change runs `MyBrowser`, a subclass of `BetaAbstractBrowserToolset20260801`, with the tool runner, the Anthropic TypeScript SDK helper that drives the agentic loop. The browser toolset class, which serves Claude's browser use tool, is in beta.

**Comment 1: shutdown order.** The submitted override was:

```typescript
override async close(): Promise<void> {
  await this.backend.close();
  await super.close();
}
```

Reverse it. Awaiting `super.close()` first ensures that no call is still using the browser when the backend shuts down:

```typescript
override async close(): Promise<void> {
  await super.close();
  if (!this.backend.closed) {
    await this.backend.close();
  }
}
```

**Comment 2: cleanup placement.** Put `await browser.close()` in a `finally` block around the run. The toolset instance itself goes in `tools` when using `toolRunner`.

**Comment 3: the URL policy.** The function that vets `navigate` URLs is passed to the constructor as `urlPolicy`. It takes a `BetaURLContext` and the URL string, throws `ToolError` with a message to refuse, and returns nothing to allow.

**Comment 4: early start.** Adding `runToolsEagerly: true` next to `stream: true` lets a browser call begin before the response ends. The streaming runner yields streams, so read each with `await stream.finalMessage()`.

Suggested version, with `backend` and `urlPolicy` as your own code:

```typescript
const client = new Anthropic();
const browser = new MyBrowser(backend, { urlPolicy });
try {
  const runner = client.beta.messages.toolRunner({
    model: "claude-opus-5-6",
    max_tokens: 1024,
    tools: [browser],
    messages: [{ role: "user", content: "Open example.com and tell me the page heading." }],
    stream: true,
    runToolsEagerly: true
  });
  for await (const stream of runner) {
    console.log(await stream.finalMessage());
  }
} finally {
  await browser.close();
}
```